**Retrospective: adding prompt caching to a board game rules bot (Claude API, TypeScript)**

**What the bot did.** Every player question became one `client.messages.create` call to `claude-opus-5-6`. The rulebook, about 50KB of text, went in as the `system` prompt, and the user message was one short line such as "Summarize the key points". The same rulebook was therefore sent again with each question.

**Why we picked caching.** Prompt caching is the Claude API cost strategy for many requests that share the same context, and a large fixed document paired with short questions matches that description.

**The change.** We chose automatic caching, the simplest form. It took one added line, placed at the top level of the request next to `model`, `max_tokens`, `system` and `messages`:

```typescript
const response = await client.messages.create({
  model: "claude-opus-5-6",
  max_tokens: 16000,
  cache_control: { type: "ephemeral" },
  system: rulebookText,
  messages: [{ role: "user", content: "Summarize the key points" }],
});
```

With `cache_control` in that position, we did not have to choose a block ourselves. The API caches the last cacheable block of the request.

**What confused us.** A teammate deployed the change, asked a single question, saw an ordinary charge and proposed a rollback. That charge was the expected one. The first request is billed at full cost, and savings arrive only with subsequent requests that reuse the cached context. One call could never have shown a discount.

**What we do now.** Our test for caching sends several questions against the same rulebook and judges the later calls, treating the opening call as a full-price request.